**Q: Can I set a default advisor for Claude Code from a config file, without launching a session first?**

Yes. Put the `advisorModel` key in your Claude Code settings file:

```json
{
  "advisorModel": "opus"
}
```

That makes Opus the persistent default for the advisor, the second, typically stronger model that Claude consults at key moments such as before committing to an approach. No open session is needed to configure it this way.

The advisor still requires a main model that supports it. It is also deprecated and turns off in January 2027. Using it after that takes the `CLAUDE_CODE_ENABLE_DEPRECATED_ADVISOR` environment variable set to `1`, on Claude Code v2.1.353 or later.